Reviewing her upload preview, a nonprofit's finance lead sees that her cold wallet is marked in yellow. She fears that continuing will either fail or leave two copies of the wallet in Tres Finance.

Neither happens, according to the tres-wallets-upload skill in the TRES Finance plugin for Claude Code. When Claude's check against Tres finds a wallet with the same address and network, the skill marks the row as a yellow warning reading "Exists (ID: XXXXX)", where the placeholder is the wallet's ID in Tres. It is a warning and not an error because the TRES API updates the existing wallet instead of duplicating it.

In the preview table the row looks like this:

```
| 2 | Cold Wallet | bc1q...xyz | BITCOIN | | ⚠️ Exists (ID: 12345) |
```

The row counts under "already exist" in the summary line.